Tomás uses a MacBook at home and a Windows desktop at the office. He assumed he needed two shortcut files for Claude Code, one saying "option" and one saying "alt".

The modifier names in Claude Code's keybindings file, `~/.claude/keybindings.json`, already cover both machines. They fall into four groups:

- `ctrl` or `control` is the Control key.
- `shift` is the Shift key.
- `alt`, `opt`, `option` or `meta` is Alt on Windows and Linux and Option on macOS.
- `cmd`, `command`, `super` or `win` is Command on macOS, the Windows key on Windows and Super on Linux.

So Tomás can write `meta+p` in both places, and it means Option+P on the Mac and Alt+P on the desktop. The fourth group carries a condition: Claude Code detects it only in terminals that report the Super modifier, which most terminals don't send.